How many requests does a retry take, and which models can it use? A developer of a microscopy note-taking app needs both answers before choosing how to recover when the Claude API declines a researcher's question.

Such a decline is a refusal (`stop_reason` is `refusal`), and fallback sends the same request to another model. The two built-in forms differ on exactly these points.

Server-side fallback has the API perform the retry inside one request. Its limit is model choice: you can name only permitted models. Client-side fallback is one setting on the SDK client, and its cost is that each retry is another request.

If keeping everything in a single request matters most and a permitted model is acceptable, server-side fallback fits. If the app uses the SDK and extra requests are fine, client-side fallback fits. Both are in beta. A team that needs custom logic can write its own retry instead.